Encrypting an Anthropic Workspace's stored data with a customer-managed encryption key (CMEK) has two prerequisites: the organization must have CMEK enabled, and a key configuration must be created through the External Keys API. The ID of that configuration is then given to the workspace in Terraform. With the Anthropic Terraform provider, the argument that receives it is `external_key_id` on the `anthropic_workspace` resource.